**Comparison: three player-facing skills in the Xsolla AI Toolkit**

Listed as a plugin in the Claude marketplace on claude.com, the Xsolla AI Toolkit is a set of Xsolla agent skills that call Xsolla REST APIs directly. Its guided, end-to-end workflows span merchant setup, catalog design, Login/NewID, Pay Station, webhooks, storefront build and shop branding. Three of its skills deal with signing players in and taking their payments, and the plugin's listing gives each a separate job.

| Skill | Xsolla product | Job | Package named |
|---|---|---|---|
| login-setup | Xsolla Login (NewID) | Integrates player identity | none in the listing |
| login-styling | Login Widget 2.0 | Applies a style, theme or brand | `@xsolla/login-sdk` |
| headless-checkout-integration | Xsolla Headless Checkout | Integrates the payment UI | `@xsolla/pay-station-sdk` |

Both login skills touch Xsolla Login, but at different levels. The login-setup skill integrates the product itself, also known as NewID. This is the player identity layer, and it issues JWTs (JSON Web Tokens) for the Store, Pay Station, webhooks and the partner's own backend. Publisher Account configuration belongs to this skill as well. By contrast, login-styling changes how the widget looks on its sign-in, sign-up and password-reset screens, mainly by an API-based path.

Payment is the subject of headless-checkout-integration. The listing describes Xsolla Headless Checkout as a fully customizable, client-controlled payment UI built on the `@xsolla/pay-station-sdk` JavaScript SDK, and it states that card data stays isolated in secure iframes.